qpdf rotates PDF pages through its `--rotate` option. In the example from Anthropic's pdf skill, part of the anthropics/skills repository on GitHub, the command names input.pdf as the input and output.pdf as the result, and the value `+90:1` rotates page 1 by 90 degrees.

```bash
qpdf input.pdf output.pdf --rotate=+90:1  # Rotate page 1 by 90 degrees
```